**Required fields compared: six FHIR R4 resources in the `fhir-developer` skill**

The `fhir-developer` skill belongs to Anthropic's Claude for Healthcare plugin, which is experimental and not validated for clinical use. Its reference file `references/resource-examples.md` gives sample JSON for common FHIR R4 resources and states which elements six of them must contain. The requirements run from none to four.

| Resource | Required elements |
|---|---|
| Patient | none |
| Medication | none |
| Condition | `subject` |
| Observation | `status`, `code` |
| Encounter | `status`, `class` |
| MedicationRequest | `status`, `intent`, `medication[x]`, `subject` |

Patient and Medication sit at one end. Every Patient element is optional, although the sample Patient fills in `id`, `meta` (holding `versionId` and `lastUpdated`), `identifier`, `name`, `gender` and `birthDate`. The sample Medication has no mandatory fields either, and it carries an RxNorm `code` and a `form` of SNOMED CT `385055001` (Tablet).

The `subject` element, a reference to the patient in these samples, is treated differently from one resource to the next. It is the single requirement of a Condition, whose `code` and `clinicalStatus` are optional. MedicationRequest also requires it. For Encounter, the reference marks both `subject` and `period` as optional (0..1). The Observation sample includes a `subject` reference, but only `status` and `code` are listed as required.

Two required elements have a shape worth noting. Encounter's `class` is a Coding used directly and not a CodeableConcept. MedicationRequest's `medication[x]` stands for a choice: `medicationCodeableConcept` names the drug inline, and `medicationReference` points to a Medication resource.